**Empty or filled thinking text in a Claude stream**

If every streamed delta of a `thinking` block has an empty `thinking` string, that matches the behavior of `display: "omitted"` in the Claude Messages API, where each block still sends at least one such event. To receive a summary of Claude's thinking, with text like "Let me solve this step by step...", use `display: "summarized"`. Under both settings, the events involved are `content_block_delta` events whose delta type is `thinking_delta`.